**Q: I closed every Claude Code window and it *still* says another Claude Code process is refreshing my login. Won't `/login` just get stuck behind the same thing?**

It won't. Signing in again doesn't wait on the refresh lock, so `/login` is the right move here:

```text
/login
```

The refresh lock is shared by Claude Code processes on the same machine and is held while an expired claude.ai login is renewed. A process that exits mid-refresh can leave the lock behind, which is why the message also says `(or exited mid-refresh)` and can show up with nothing else running. When the error returns and no other Claude Code process is active, sign in with `/login`.